Rolling members back to an earlier plugin version is a served-version change, and it fails with `400` when a Claude Enterprise organization's customer-managed encryption key is unavailable. Uploading a new plugin, uploading a new version of an existing plugin, and downloading a version's archive of files fail in the same way. For each of these Plugins API operations, the error code in the response is either `cmek_key_disabled` or `cmek_key_network_blocked`.